**Q: How can I tell how far someone got in a Claude Academy course, and what if I see a value my code doesn't know?**

Read the `status` object of the `BetaAcademyEnrollment`, which the Claude API's beta List Academy Enrollments endpoint (`GET /v1/organizations/academy/enrollments`) returns. It has four forms:

- Type `enrolled`: the member has enrolled.
- Type `in_progress`: the member has started a lesson.
- `BetaAcademyEnrollmentCompletedStatus`: the member has completed the course.
- Type `withdrawn`: the member has withdrawn from the course.

Treat any `type` you don't recognize as not completed. In practice, count a completion only on a positive match with the completed status, never by ruling out the other three. The endpoint is available only to Claude Enterprise organizations without HIPAA readiness enabled.